**Q: I thought a workspace setting in Claude Tag forced every channel to match. So why does one channel use a different model from the rest?**

Workspace settings aren't forced onto channels that have their own. Claude Tag admin settings mostly apply per scope, meaning a channel, a workspace, or the whole organization. A scope without its own setting inherits from its parent, and a channel's setting overrides its workspace's.

The likely explanation is that the odd channel has its own model set, while the others inherit theirs. This design lets two channels run with different connectors, models, and instructions. You can check on that channel's page, on the Channels tab under Claude's access at `claude.ai/admin-settings/claude-tag`.